Every Monday, Amara sets a phone reminder to ask Claude to check her mobile app's dependencies for updates. She'd like that to happen without the reminder, alongside the rest of the app work Claude coordinates. She also has an older nightly job she set up months ago and doesn't want to disturb.

Amara's work lives in a Claude Code project, the public-beta feature where Claude runs tasks as threads from one conversation. She asks for the scheduled work there, for example "Check the dependencies every Monday." Claude creates a cloud scheduled task that runs as threads in that project and appears in its **Scheduled tasks** view. Her nightly job, created outside the project, keeps working on its own. On Team and Enterprise, a project's scheduled tasks skip their runs while the organization's **Project coordinator** setting is off.